A teacher who covers history, geography and civics in one year keeps reaching for the same organizer and doubts it fits every task. The social studies reference of Anthropic's `k12-lesson-differentiation` skill maps each type of disciplinary thinking to a primary scaffold. Chronological reasoning or sequence gets an annotated timeline or a cause-effect chain organizer. Primary source analysis gets a guided annotation frame, either SOAPS (Source, Occasion, Audience, Purpose, Subject) or HAPP (Historical context, Audience, Purpose, Point of view). Geographic or spatial reasoning gets a labeled map with structured guiding questions. Civic argument or claim-based reasoning gets a CER frame, meaning Claim-Evidence-Reasoning. The choice follows the thinking type rather than the grade level, so her geography task and her civics debate would carry different supports.